**Q: Our database needs a connection secret and lives in a private VPC. I assumed I'd have to stand up an MCP server to expose it to a Claude Managed Agent. Is that the recommended route?**

No server is required. Anthropic's recommended pattern for connecting any secret-bearing data source to Claude Managed Agents is the host-side custom tool: the agent calls a tool you defined, the session pauses with `requires_action`, your own process runs the query, and you return a `user.custom_tool_result` event.

This has four benefits:

- The secret never enters the sandbox.
- The database can sit in a private VPC.
- The agent is constrained to a fixed, audited set of queries.
- No standing server is needed.

For MongoDB, a self-hosted MCP server remains an alternative when the agent needs a broader query surface than a fixed set.